# Postmortem: a release-notes job that published half a sentence

**Summary.** In this hypothetical incident, a bash job asked Claude, through the Claude Messages API, to draft release notes. It extracted the reply with `grep` and `sed`. One day the draft contained a quoted feature name, the pattern stopped at the escaped quote, and a truncated line was published.

**Root cause.** The job treated JSON as lines of text. A JSON string may hold any character, so regex matching breaks on quotes, escape sequences and multi-line content. The tool for reading Claude API responses in a shell is `jq`, run on a response that was first captured with `response=$(curl -s ...)`.

**Contributing factor.** The author assumed that the reply was one string. In a Messages API response, `content` is an array of blocks, and text is found by filtering on `type == "text"`.

**Fix.** The job now prints every text block:

```bash
echo "$response" | jq -r '.content[] | select(.type == "text") | .text'
```

A script that wants only the first text block uses this filter instead:

```bash
echo "$response" | jq -r 'first(.content[] | select(.type == "text")).text'
```

**Follow-up.** We also log why the reply ended. A non-streaming response has a top-level `stop_reason` field, the same one that tool-use loops read:

```bash
stop_reason=$(echo "$response" | jq -r '.stop_reason')
```

The `-r` flag strips the JSON quotes around a string value, so the variable holds the bare word. If the job ever streams, this value moves to `delta.stop_reason` in the `message_delta` event, for example `"end_turn"`.